The Meeting SDK Android runbook in the partner-built Zoom plugin for Claude has a decision-tree branch for the case where the UI loads but the app cannot join. It attributes the symptom to a wrong role, ZAK or password field, or to invalid meeting data. The ZAK is the credential that the runbook lists for host start flows when needed.